`kubectl create secret generic` loads the agent identity signing key into Kubernetes for a self-hosted Claude Managed Agents server. The key signs the short-lived tokens that name each agent.

```bash
kubectl -n cma-server create secret generic cma-agent-identity --from-file=agent-identity/signing-key.pem
```

Next, set `server.agentIdentity.secretName` to `cma-agent-identity` in the server chart's values file. To bring the configuration into effect, follow the "Apply a change to the settings file" procedure, which is also the one to use after changing only the settings or key files.